A developer building a coding assistant gives Claude the `bash` and `text_editor` tools through the Claude API and asks it to fix a failing test. The response requests a shell command, yet nothing changes on disk. He had assumed that because Anthropic designed these tools, Anthropic would also execute them.

Both are client tools, meaning tools that run in the developer's application. That category covers two groups: user-defined tools, and tools whose schemas Anthropic defines, such as `bash` and `text_editor`. Anthropic supplying the schema does not change where execution happens.

The assistant therefore has to handle these calls as it would a function the developer wrote himself. When the response has `stop_reason: "tool_use"`, his code reads each `tool_use` block, runs the command or applies the edit, and returns the outcome to Claude in a `tool_result` block.